A backend engineer at a tutoring company has inherited an Android project that embeds Zoom meetings. Two credential fields in the configuration are empty, and the colleague who set them up has left. He needs to know whether he can skip them and where the values live.

He cannot skip either one. The Android Meeting SDK reference in the Zoom plugin, part of Anthropic's knowledge-work-plugins repository, marks both as required. `ZOOM_SDK_KEY` is the SDK signing identity, and `ZOOM_SDK_SECRET` is the server-side signing secret.

Both values sit in the same place: Zoom Marketplace -> Meeting SDK app -> App Credentials. He opens Zoom Marketplace, selects the Meeting SDK app, and copies the two values from App Credentials. The same reference says to generate signatures server-side only, so the secret goes on his server and stays out of the mobile app.